# Pairing session transcript: a draft-and-review job on Claude Managed Agents

*Two developers plan a job with dynamic workflows, a Claude Managed Agents beta feature (header `managed-agents-2026-04-01`).*

**Ines:** We need a reviewed summary for each of 300 product manuals. One conversation won't hold that.

**Tomas:** That's what dynamic workflows is for. You describe the job, and the agent writes a workflow, which is a program that runs other agents, collects their output and combines it. Executing it once is a workflow run.

**Ines:** Can a summary go back for revision when the review rejects it?

**Tomas:** Yes. Within a phase, meaning a named stage of the run, the program can repeat work and branch on an agent's result. It can have a draft revised until the review passes or a set number of rounds is used up.

**Ines:** I'd like our own reviewer agent to be available for that.

**Tomas:** Add it to `predefined_agents` under `workflows`. Your service is in Java, so the list is `predefinedAgents`, the same as in PHP. C# and Go use `PredefinedAgents` under `Workflows`. The writers could be inline agents, which the program defines itself.

**Ines:** And if a writer fails outright?

**Tomas:** The server usually runs it one more time on a fresh thread while the others continue. Usually, not always. A second failure leaves the program to handle it or let the run end.

**Ines:** So `completed` tells me all 300 worked?

**Tomas:** No. A run can end `completed` after the program has handled failures. Tell the session's agent to report what failed. You can also guide how the run splits the manuals and how it reacts to a failed agent.